**Validating `x-mcp-header` custom headers**

`x-mcp-header` is an annotation on a property in an MCP tool's `inputSchema` that mirrors the parameter into an `Mcp-Param-{Name}` HTTP header:

```json
"priority": {
  "type": "string",
  "description": "Request priority: low, normal, or high",
  "x-mcp-header": "Priority"
}
```

SEP-2243, the Model Context Protocol proposal created 2026-02-04 for Streamable HTTP, applies the standard headers' validation rules to these custom headers. When a value is provided, the client MUST include the header and the server MUST check it against the body. The SEP is Final, and the current specification is authoritative.